**Q: Could you show me a curl command that checks whether my GitHub plugin marketplace would sync into claude.ai?**

This call to the Validate Plugin Marketplace Repository endpoint checks the tip of the `main` branch:

```bash
curl https://api.anthropic.com/v1/organizations/plugin_marketplaces/validate_repository \
    -H 'Content-Type: application/json' \
    -H 'anthropic-version: 2026-10-21' \
    -H "Authorization: Bearer $ANTHROPIC_API_KEY" \
    -d '{
          "repository_url": "https://github.com/example-org/example-marketplace",
          "ref": "main"
        }'
```

Swap in your own public github.com repository for `repository_url`. Set `ANTHROPIC_API_KEY` to an Admin API key with the `read:plugins` or `write:plugins` scope. Because the request omits the optional `anthropic-beta` header, it must send `anthropic-version`. The Plugins API serves Claude Enterprise organizations only, excluding those with HIPAA readiness enabled.